A property-management assistant on Claude Fable 5.1 drops tenants' photos through a size cap and also trims old tool results later in a chat. The team lead sorted these problems by error-log volume and wants a sounder order.

Log volume misleads under preserved thinking, where the Claude API checks each `thinking` block against the conversation that produced it. One edit invalidates every thinking block after it, and the same stale block fails again on each later request that replays it, so per-request counts overstate the damage.

A preserved-thinking migration gives each cause three measures instead:

```
Conversations affected | First-break turn | Reasoning lost (turns)
```

The last one sets the order, and the causes table is captioned "ranked by reasoning lost". Whichever edit, the photo cap or the trimming, costs more turns of reasoning goes at the top.